**Postmortem: a homework helper that failed only on hard questions**

*Summary.* A tutoring app calls `claude-opus-5-6` through the Messages API with the Python SDK and `thinking={"type": "adaptive"}`. Thinking is the reasoning Claude does before it answers. The app failed to show a reply for multi-step problems.

*Cause.* The handler read the answer by position:

```python
answer = response.content[0].text
```

When Claude Opus 5.6 thinks, the Messages API places thinking blocks ahead of the answer, so position zero held a thinking block instead of a text block.

*A false lead.* The on-call engineer logged the first block and found this:

```json
{
  "type": "thinking",
  "thinking": "",
  "signature": "EosnCkYICxIMMb3LzNrMu..."
}
```

She took the empty string as a sign of a corrupted response. The block was normal. The `thinking` field holds either a summary or nothing, and nothing is the default. Raw reasoning never comes back as readable text. The `signature` is there even when the text is empty: it is the full thinking in encrypted form, which Claude can pick up in a later turn.

*Fix.* The handler now selects blocks by type:

```python
for block in response.content:
    if block.type == "text":
        print(block.text)
```

*Related finding.* The team had sized `max_tokens` for the length of a typical answer alone. Thinking counts toward that same limit, so the value has to leave room for the reasoning as well as the reply. The team set `max_tokens=16000`, the figure in Anthropic's example request for `claude-opus-5-6`.

*Action items.* Search the codebase for other reads of `content[0]`, and stop alerting on empty `thinking` strings.